You.com is committed to a user-centric, ad-free experience, which Anthropic's customer story on the company said was resonating strongly with users. Bryan McCann, You.com's CTO, described the effect on the platform, which uses Claude among other large language models: "Users accomplish tasks in minutes that used to take hours of searching and scrolling."